"Fetched 35,000 of ?" reads the progress bar in an admin tool at a food-delivery company. The developer is downloading the organization's Claude activity records page by page and keeps searching the response for a grand total to fill in the blank. She also hoped to compare a server-side hash at the end.

Neither value exists. The list endpoints of the Compliance API on Claude Platform return no `total_count` field and no checksum, so a client has no server-supplied figure to compare an export against.

The stop signal for an Activity Feed traversal is `has_more`: keep paging until it is `false`. Evidence of completeness has to come from the integration's own log, which records the starting cursor, the terminal `last_id`, the number of records exported, the run timestamp and the `request-id` of the final page. The progress bar can show a running count only.